Hand-rolled HTTP calls to Claude had piled up in two corners of a dental-supply wholesaler. The online catalog, written in PHP, used Claude for product blurbs, and the desktop inventory tool, written in C#, used it to summarize stock notes. The developers wanted an official client library, or SDK, for each language.

Anthropic launched both within two weeks. The PHP SDK arrived in beta on August 27, 2025, hosted on GitHub at `anthropics/anthropic-sdk-php`. The C# SDK followed in beta on September 8, 2025, at `anthropics/anthropic-sdk-csharp`. The catalog team could begin moving to the PHP SDK in late August, while the inventory team had its option from September 8. Each SDK carried beta status at launch, which the developers recorded in their migration plan.